Someone who wants a workout plan for injury recovery, physical therapy, flexibility or general fitness often ends up piecing together advice from multiple websites. An alternative is to have the research done, structured into a routine and stored straight in Apple Notes, ready to consult while exercising. The Claude desktop app on a Mac does this when its Notes connector is enabled. A doctor or physical therapist remains the authority on medical questions, because what Claude researches is no substitute for their advice.